`undici` is the npm package that supplies `ProxyAgent`, the class used to send Anthropic TypeScript SDK requests through a proxy on Node.js. The major version to install is 7:

```bash
npm install undici@7
```

Version 8 has a known incompatibility. The SDK makes its requests with the built-in `fetch`, and on Node.js 22 and 24 the `ProxyAgent` from `undici` 8 doesn't work with that function.